**Q: Does moving off Claude Opus 4.5 get me anything new for web tasks, or is Claude Opus 5.6 only a list of things to fix?**

You do gain a capability. Claude Opus 5.6 supports the browser use tool, which is meant for tasks inside webpages. It comes as one of the changes from models released after yours, so it is new to code migrating from Claude Opus 4.5, and equally to code migrating from Claude Opus 4.7, Claude Opus 4.6 or Claude Opus 4.1. If part of your agent's work happens within a webpage, the browser use tool is available for it once you are on `claude-opus-5-6`.